`messages_changed` is what Claude API cache diagnostics returns in `cache_miss_reason.type` when the divergence between two requests sits in the conversation history. It applies once the model, the system prompt and the tools all match the previous request. What differs is an earlier entry of the `messages` array, which was altered, reordered or removed. The type describes changes to existing entries, as opposed to a list that only grew by having new messages appended at its end.